Supermetrics' Claude connector, which lets marketers query live ad and analytics data and manage campaigns by talking with Claude, launched in February. According to Anthropic's case study on Supermetrics, its active users grew by an average of 250% month over month after that launch. Mikael Thuneberg, the company's founder and co-CEO, put it this way: "Our Claude product has gained popularity faster than anything we've launched before."